Gusto is one of the customers Anthropic cites for non-engineering work with Claude. According to Anthropic, a single member of Gusto's commercial legal team built a tool in a few hours that turns negotiated terms into signature-ready contracts. Turnaround fell from over a week to hours, and that person still reviews anything negotiated.